**What a first contribution to MCP makes you**

A person who files an issue, starts a discussion, sends a pull request, fixes documentation, joins a working group conversation, or helps another community member in the Model Context Protocol (MCP) project already holds a recognized role. There are no formal requirements to meet, because the project welcomes all contributions, code or otherwise. SEP-2148, the MCP Contributor Ladder (a Final process proposal dated 2026-01-15), calls this role Contributor and places it on the first rung, below Member, Maintainer and Core Maintainer.